**Claude Cowork's three permission modes**

Claude Cowork has three modes that determine when Claude asks permission before taking an action, such as using a connector:

- **Manually approve** (Manual), formerly "Ask before acting"
- **Automatically approve** (Auto)
- **Skip all approvals** (Skip), formerly "Act without asking"

The mode isn't locked in at the start of a task. It can be changed at any time from the mode selector in the chat box.